Claude Code diagnosed a Kubernetes outage for Anthropic's Data Infrastructure team, as told in Anthropic's July 24, 2025 article. When the clusters stopped scheduling pods, the team fed it dashboard screenshots. Claude guided them menu-by-menu through Google Cloud's UI until they found the cause, pod IP address exhaustion. It then provided the exact commands to create a new IP pool and add it to the cluster, saving 20 minutes during the outage.